**Our team is a mix of MacBooks, Linux workstations and a few Windows laptops. Can all of us use Claude Code's sandbox for shell commands, and can we make it mandatory?**

Everyone can use it, though the Windows users have an extra step. Bash sandboxing, the Claude Code feature that runs Claude's shell commands under operating system limits, works on macOS, Linux, and WSL2. On Windows, you run Claude Code in WSL2 to get it. The Linux and WSL2 machines need two packages installed before sandboxing is turned on.

Sandboxing is off until it's turned on, and an individual enables it by running `/sandbox` and choosing a sandbox mode. An organization can also require Bash sandboxing for a team.